**When the gcloud-based helper script is the wrong choice**

If users of Claude Desktop on 3P run Code sessions over SSH, one example helper script should be avoided, because the token it prints holds every Google Cloud permission the user has. A helper script is an executable on the device that outputs a Google access token, here for Claude Models on Google Cloud (Anthropic managed), Anthropic's Claude API billed through Google Cloud. The example targets macOS or Linux and depends on the user having completed gcloud CLI sign-in. It is a two-line wrapper around `gcloud auth application-default print-access-token`:

```bash
#!/bin/bash
exec gcloud auth application-default print-access-token
```